**Practice exercises: Claude Managed Agents in the PHP SDK**

**Exercise 1.** A PHP script receives webhook requests. Write the call that authenticates one, and say what it yields.

*Solution.* `$client->beta->webhooks->unwrap(file_get_contents('php://input'), getallheaders())` takes the raw body and the headers, and tests the signature against `ANTHROPIC_WEBHOOK_SIGNING_KEY`. The outcome is either the typed event or a thrown `Anthropic\Core\Exceptions\WebhookException`.

**Exercise 2.** A loop over `$client->beta->sessions->resources->list($session->id)->data` reads `$entry->id` for everything attached to a session. Which entries does it mishandle?

*Solution.* Those whose `type` is `memory_store`, since they have no `id`. Open the loop body with `if ($entry->type === 'memory_store') continue;`.

**Exercise 3.** Three sessions are using an environment when someone runs `$client->beta->environments->archive($environment->id)`. What changes?

*Solution.* The environment turns read-only, and the three sessions carry on.

**Exercise 4.** An agent declares an MCP (Model Context Protocol) server named `github`. Build a `tools` value that exposes this server, keeps the built-in agent toolset under the auto permission policy, and switches off both web tools.

*Solution.* Both toolsets go in one array. All the classes come from `Anthropic\Beta\Agents`, and this form needs PHP SDK 1.0.0 or later, as older releases want `type:` on most `::with()` calls.

```php
$tools = [
    BetaManagedAgentsMCPToolsetParams::with(mcpServerName: 'github'),
    BetaManagedAgentsAgentToolset20260401Params::with(
        defaultConfig: BetaManagedAgentsAgentToolsetDefaultConfigParams::with(
            permissionPolicy: BetaManagedAgentsAutoPolicy::with(),
        ),
        configs: [
            BetaManagedAgentsWebFetchToolConfigParams::with(enabled: false),
            BetaManagedAgentsWebSearchToolConfigParams::with(enabled: false),
        ],
    ),
];
```

Under `auto`, a tool call can pause until it is approved, so the event loop has to answer such calls.